**Implementation criteria of the MCP Filesystems Working Group**

The Model Context Protocol (MCP) Filesystems Working Group has two success criteria that concern implementations. The first calls for reference implementations in at least two Tier 1 SDKs. The second calls for two independent server implementations that exercise the adopted filesystem operations against a common client. They stand alongside the criteria about accepted proposals and the resolution of open ones.